**Agent SDK or Managed Agents, if both save me from writing the loop?**

*I've ruled out building everything from scratch on the Messages API. The remaining two look alike to me, and I can't find the line between them.*

The line is who runs it. You're right about the overlap: with either the Claude Agent SDK or Claude Managed Agents, you don't write the agent loop (the cycle that drives the agent) or tool execution. With the Agent SDK, those pieces run in a process you operate. With Managed Agents, Anthropic hosts them, and it hosts the runtime too. Pick the Agent SDK if you want to keep operating the process yourself. Pick Managed Agents if you want to offload the most to Anthropic.